**Q: When did Anthropic add prompt-improvement tools to its developer console, and what was the point of them?**

Anthropic announced them on October 14, 2024. On that date it introduced two abilities inside the Anthropic Console, its developer console: improving prompts, and managing the examples that go into prompts. Both work directly in the Console. Anthropic gave two aims for the release. One was to make it easier for developers to apply prompt engineering best practices, and the other was to help them build more reliable AI applications. The prompt-improving tool is called the prompt improver, and it has Claude refine a prompt automatically with techniques such as chain-of-thought reasoning and example enrichment.